Marek, a mobile developer, collected helper definitions from several teammates, each pinned to a different model. He wants them to follow whatever he selects for his main conversation, without naming a fixed model or editing the files.

Claude Code v2.1.257 or later handles this when he sets `CLAUDE_CODE_SUBAGENT_MODEL_FORCE` and leaves `CLAUDE_CODE_SUBAGENT_MODEL` unset:

```json
{
  "env": {
    "CLAUDE_CODE_SUBAGENT_MODEL_FORCE": "1"
  }
}
```

Subagents then use the main conversation's model. The built-in Explore subagent, which searches codebases, is the exception and follows its own built-in rule. That rule is the parent conversation's model, unless the parent runs Fable. In that case Explore runs on Opus with a Claude subscription, an Anthropic Console account, or an LLM gateway reached through `ANTHROPIC_BASE_URL`. It stays on Fable on Amazon Bedrock, Google Cloud's Agent Platform, Microsoft Foundry, Claude Platform on AWS, or a Claude apps gateway.